One display on a Claude Enterprise MCP tunnel's page can stand for two different starting points. A tunnel that has already moved from alpha to release 3.0.0 or later takes the standard upgrade, while one still on a `3.0.0-alpha` chart release takes the alpha-release upgrade. Both show a **Beta token** or the message "Use connect tokens for this tunnel" in **Organization settings > Tunnels**. Go by that token or banner, since the **Beta** badge doesn't pick the path. The checks for upgrading from research preview come before either procedure.